**Doesn't the `usage` block in a Claude API response explain why the prompt cache missed?**

It shows that a miss happened, and nothing about the cause. When you are not using cache diagnostics, the only signal of a prompt cache miss is `usage.cache_read_input_tokens` dropping to zero. That number gives no indication of what changed in the request, so a reordered tool, a timestamp in the system prompt, and an edited earlier message all look the same from there.

For the explanation, opt in to cache diagnostics, which compares a request with the previous one. Add a `diagnostics` object to each request and pass the previous response's `id` as `diagnostics.previous_message_id`. The response then describes the first point at which the two requests diverged.